Code that waits for a thread-level webhook to announce the end of the primary thread in a multiagent Claude Managed Agents session will never receive one. The primary thread's end arrives as a session-level event, `session.status_terminated`. Child threads are different: one that finishes its work or gets archived is reported at the thread level by `session.thread_terminated`. The same child-only rule applies to the idle notification, `session.thread_idled`.